Not every release of self-hosted Claude Managed Agents includes risk detection, the feature that checks agent sessions for risks. When the installed release lacks it, the way forward is to upgrade the server to one that has it. Once the release is right, consider who will do the setup in the console on that server. Whoever turns on risk detection there has to hold the `admin` role.